# Observing refusal fallback: signals for logs and dashboards

When a Claude SDK's beta refusal fallback middleware moves a refused request to another model, what can your monitoring see? The answer depends on the language and on whether the call streams.

**The message itself.** For a non-streaming call, the returned message opens with `fallback` blocks, one per handover between models, so counting them gives the number of handovers. Its `usage` covers the last request only and isn't a total across attempts. PHP behaves differently: it writes a `fallback` block only for a retry that carried a credit token, and for those it fills `usage.iterations` too. A PHP retry without a token therefore leaves no block to count.

**The stop reason.** Non-streaming refusals are all retried, with a credit token or without one. If the list runs out, the final refusal arrives unchanged, and `stop_reason: "refusal"` marks it.

**Callbacks.** Two SDKs have a hook:

| SDK | Option | Fires | Gives you | Default |
| --- | --- | --- | --- | --- |
| TypeScript | `onError` | When a streamed refusal reaches your code | `kind`: `no_credit_token`, `chain_exhausted` or `request_failed` | Logs the error |
| PHP | `onFallback` | Before each retry | The refused message, the entry, its index | None |

**Missing tokens.** If refusals stop carrying credit tokens, inspect the `betas` option. In Python, TypeScript, C#, Java and Ruby it defaults to `fallback-credit-2026-07-01`, which is added to each request that the middleware handles; an empty list sends no betas, and refusals then come without a token. Go and PHP have no such option and send that beta every time.